**Distributing plugins to devices that can't reach a git server or HTTPS file host**

Some managed devices have no route to a git server or an HTTPS file host. An organization running Claude Desktop on 3P can still deliver its plugins to those machines by copying them into a system-wide folder that the app loads plugins from. That folder, present on each device, is the organization plugins directory, `org-plugins/`. When devices don't have this limitation, which covers most deployments, a plugin marketplace is the recommended way to distribute plugins.